**No-op detection keeps version history free of duplicates**

No-op detection applies when an update to a Claude Managed Agents (beta) agent produces no change relative to the agent's current version. The API creates no new version in that case and returns the existing one, so the version history stays the same length. A version check still applies: if the request supplies a `version` that doesn't match the current one, it returns a 409 even though the fields it sends already equal the stored values.